Match the kind of excess input to the Claude Platform feature that removes it. If fetched pages arrive full of boilerplate, use dynamic filtering in the web fetch tool. If screenshots or other vision inputs are bigger than the job requires, apply image resizing. For tool definitions that sit unused in each request, turn to tool search with deferred loading. For several tool calls whose raw output needn't all reach the context, choose programmatic tool calling. Together these four are the platform's input-trimming levers.